**Q: We want CI to manage organization webhooks through Terraform, using a federation token scoped only to `org:admin`. Any setup catch?**

Yes: the workspace the token is tied to must be your organization's default workspace.

In the Anthropic Terraform provider, the two kinds of `org:admin`-only tokens differ. A login with only that scope isn't tied to a workspace at all. A federation token with only that scope is tied to one, yet you can't pin it with `workspace_id` in the provider block.

The federation token gets its workspace from its rule. If the rule covers all workspaces or more than one, the profile file's own `workspace_id` setting decides. Make sure whichever applies resolves to the default workspace before managing organization webhooks.